**Getting help with a grant proposal figure through BioRender in Claude**

*My grant needs a figure that reviewers will grasp quickly, and I'm no illustrator. Can Claude with BioRender help, and what do I tell it?*

Yes. With the BioRender connector set up in Claude, describe your research or experimental design, and you get relevant template and icon suggestions for building clear proposal figures. A request for a two-panel figure on CAR T cell therapy targeting solid tumors could state the panels like this:

"I need two panels: 1. T cells engineered with chimeric antigen receptors 2. CAR T cells mediate cancer cell death. Can you help me find templates that show CAR T cells receptors and CAR T cells trafficking and targeting cancer cells?"

Searching like this is free on all BioRender plans. Drafting a figure counts toward your BioRender AI usage.